Sarah Caruthers, Senior Customer Success Manager at HubSpot, is quoted on Anthropic's Claude product overview page. She gave Claude a call transcript and a couple of knowledge-based articles and said of the first output, "It genuinely felt like it was my voice." She felt she was working with a strategic partner. For a hospitality business struggling with revenue, she said, Claude used historical reporting to show the best-performing weekends and those not performing as well, work she called far beyond her typical role as a CSM.